An invoice-collecting agent built on `claude-sonnet-5` clicks "Download PDF" on vendor portals, and some clicks open a new tab. The developer had been squeezing those side effects into each click's return text.

The browser toolset in Anthropic's Python and TypeScript SDKs (beta) has a dedicated place for them. Her driver, a subclass of `BetaAbstractBrowserToolset20260801`, implements `_browser_state` in Python or `browserState` in TypeScript. The SDK calls it after each call that returns a result, including refused and failed calls, so it has to work after an error too.

The report returns every open tab. In `state_changes` it also returns what changed since the last report:

- opened tabs and download events
- navigations that the driver's request hook blocked, one `BetaNavigationRefused` each
- native dialogs that the driver dismissed, one `BetaDialogDismissed` each

She collects these events as they happen and hands over only the new ones in each report.